Grader drift can still affect an eval that was proven trustworthy before hill-climbing on a Claude-powered app began. The up-front check establishes trust at the start of the loop of running the eval, changing the app and rerunning. It does not rule out a rubric that is subtly wrong for one feature, or a canonical answer (the reference that an output is graded against) that has gone stale. Either fault appears mid-run as a feature whose results refuse to move whatever content is added.